**A per-session S3 skills folder for a Bedrock agent**

Each session of a Managed Agents agent on Amazon Bedrock can resolve its S3 skills location to a folder named after its own session ID. The substitution is done by the service at the moment the session is created, so the configuration carries literal placeholder characters. That placeholder is `{session_id}`, used as a folder name in `skills.s3_mount.s3_uri` of the `anthropic_beta_bedrock_agent` resource in the Anthropic Terraform provider.

```terraform
skills = [{
  s3_mount = {
    mount_path = "/mnt/skills"
    s3_uri     = "s3://bucket/{session_id}/"
  }
}]
```